**`addSystemMessageOfBlocks`: what to pass in the Claude API Java SDK v3**

`addSystemMessageOfBlocks` adds a system message built from a list of blocks in Java SDK v3 (API version `2026-10-21`). It succeeds two v2 methods: `addSystemMessageOfBlockParams` and the beta `addSystemMessageOfBetaContentBlockParams`. Outside beta, the list holds plain `TextBlockParam` objects rather than `ContentBlockParam`:

```java
builder.addSystemMessageOfBlocks(List.of(textBlock));
```

In beta, each block is a `BetaSystemMessageParam.Content.SystemMessageContentBlock`, created through `ofText`, `ofToolAddition`, or `ofToolRemoval`. The related `addSystemMessage` method now takes `SystemMessageParam.Content`, the content class reserved for system messages.